# Test plan: an app that displays Claude's progress updates

Progress updates are brief notes that Claude writes between tool calls for the person watching an agent. Each one arrives as its own thinking block, just before the tool call it introduces. This plan covers a Python app that calls Claude Sonnet 5.5 through the Messages API.

**Fixture.** The display setting is in beta, so every test request needs both the setting and the beta name:

```python
response = client.beta.messages.create(
    model="claude-sonnet-5-5",
    max_tokens=16000,
    thinking={"type": "adaptive", "display": "updates"},
    betas=["thinking-display-updates-2026-08-18"],
    tools=tools,
    messages=messages,
)
messages.append({"role": "assistant", "content": response.content})
```

**Case 1: history is complete.** Assert that the assistant turn added to `messages` holds every block of the response. The readable text of an update is a summary, and returning the block is what hands Claude Sonnet 5.5 its full note on the following request. A test that rebuilds the turn from displayed text alone should fail.

**Case 2: a slow stream.** Simulate several seconds of silence ahead of an update. That delay is normal in a stream, so the interface should keep waiting and show no error.

**Case 3: a truncated response.** A response that gets cut off can finish with a progress update reporting the interruption. Check that the app does not present that note as the final answer.

**Case 4: mixed thinking blocks.** Interleaved thinking is a related feature in which Claude reasons between tool calls. One response may contain interleaved thinking, progress updates, or both, so run all three combinations. With `display` set to `"updates"`, the reasoning blocks are empty, and only thinking blocks that have text should reach the status line.